Months of uploads have left the display-screen library at an architecture studio in a heap, and the office manager's developer plans to organize it by project. She searches for a permission specific to folders and comes up empty. In the granular scopes reference of the Zoom plugin for Claude (anthropics/knowledge-work-plugins), Zoom Rooms Digital Signage content folders have no scope resource of their own. The resource is the part of an OAuth scope string that names what it applies to, and these folders share the one used for content items:

```
zoom_rooms:write:digital_signage_library_contents:admin
zoom_rooms:read:digital_signage_library_contents:admin
```

Adding, updating and deleting a digital signage content folder use the `write` scope, and getting a folder uses the `read` scope. Both are also listed with a `:master` ending. The background image library differs here, since its folders have a resource called `background_library_folder`.